**The Parent Organization as the Frame for Compliance API Testing**

A Claude Enterprise parent organization groups other organizations beneath it, and the linked organizations can be claude.ai organizations or Claude Console organizations. Some things are held in common across the group: identity, SSO, and SCIM. Others stay with each linked organization, namely its billing, members, projects, and API keys. This division lets one customer operate production and staging as distinct organizations while a single key enumerates both through the Compliance API's List organizations capability.

The same structure underlies a sandbox that reaches every Compliance API endpoint. Such a sandbox consists of a Claude Enterprise sandbox organization and a Claude Console organization that share a parent. Each key type has its own job there. The Activity Feed is exercised with an Admin API key, and the chat, file, project, and session endpoints are exercised with a Compliance Access Key.

The two halves come from different places. An Anthropic representative provisions the Claude Enterprise sandbox organization on request. The Claude Console organization is self-service: a developer creates it at `platform.claude.com`, using the same email address. Where a Claude Enterprise organization already exists, its primary owner can switch on the Compliance API directly in claude.ai.

Joining the halves is the primary owner's task. In claude.ai, under **Organization settings**, the Organization and access page (`claude.ai/admin-settings/organization`) has a **Merge organizations** section that links the two under a shared parent. That section is displayed only when the organization has a parent organization and a verified domain, and verification is the **Verify your domain(s)** step of SSO setup. Hybrid deployments do not see it, and neither do organizations whose parent is enrolled in Centralized Management.